Paying again on each turn for a first-model attempt that will probably be declined is avoidable in a multi-turn conversation on the Claude API. Server-side fallback, the beta feature that passes refused requests to another model, includes sticky routing, which bypasses the first model on later turns, and a skipped attempt is not billed. To get this saving, continue sending `fallbacks` with each later request.